Brainstorming on a whiteboard, building a sheet, and sharing data are three tasks that Anthropic says users can carry out directly in Claude. Anthropic announced these abilities in a single post, which claude.com lists under its resources on exploring, analyzing, and visualizing data with Claude. The products introduced there are named Claude Whiteboards, Claude Sheets, and Claude Data.